# Decision guide: SDK version and transport for a TypeScript MCP server

Anthropic's anthropics/skills repository contains the mcp-builder skill, whose Node/TypeScript guide covers v2 of the TypeScript SDK for the Model Context Protocol (MCP). Two decisions come before any tool code.

## Which SDK version?

- **A new project.** The guide builds on `@modelcontextprotocol/server`, the v2 package, and describes v2 as the current stable release.
- **A project that already depends on `@modelcontextprotocol/sdk`.** That is the v1 package. The guide says either to follow the skill's v1 guide or to migrate before applying v2 patterns.

## Which transport?

Every v2 server begins with `npm install @modelcontextprotocol/server zod`, and development tooling comes from `npm install -D @modelcontextprotocol/client typescript tsx @types/node @types/express`. In both options below, `createServer` is the function that builds and returns the server.

- **stdio only.** Start the server with `serveStdio(createServer)`, which takes over from v1's `new StdioServerTransport()` followed by `server.connect(transport)`. The `StdioServerTransport` class from `@modelcontextprotocol/server/stdio` continues to work as well. Such a server can leave `express`, `@types/express` and both adapter packages out of package.json.
- **Streamable HTTP.** Add `npm install @modelcontextprotocol/express @modelcontextprotocol/node express`. Combine `createMcpHandler(createServer)`, `createMcpExpressApp()` and `toNodeHandler()`, which replace the v1 pairing of a per-request `StreamableHTTPServerTransport` and `express.json()`.

The guide's template sets these ranges: ^2.3.1 for `@modelcontextprotocol/server`, ^2.0.2 for the `@modelcontextprotocol/express` adapter, ^2.1.1 for the `@modelcontextprotocol/node` adapter, ^5.1.0 for `express` and ^4.2.0 for `zod`. The client package `@modelcontextprotocol/client` ^2.3.1 is a dev dependency.

## Where to look for more detail

The index of the complete v2 documentation is `https://ts.sdk.modelcontextprotocol.io/v2/llms.txt`. Each documentation page can also be fetched as markdown from its `.md` URL.